**"Access blocked: your institution's admin needs to review Claude for Google Drive"**

This message may appear when Claude's Google connectors aren't working in an organization that uses Google Workspace. The Google Workspace admin may need to allow Claude as a trusted application:

1. Go to Security > Access and data control > API controls > Manage third-party app access.
2. Click "Add app," then select "OAuth App Name."
3. Search for "Claude" and set it as "Trusted."
4. Wait approximately 15 minutes for Google's policy to propagate, then try connecting again.